A white-label chatbot builder signs a travel software firm. The firm's staff use Claude for their own work, and the firm also offers a Claude-powered assistant to the hotels it serves. The builder's developer hopes that one onboarding will cover all of that traffic.

With Enterprise Frontier Safeguards (EFS) on Claude Platform, it won't. When a platform's customer serves Claude to their own customers, the onboarding steps can give EFS only to that customer's internal use. Here, the staff's work can qualify, while the hotels' traffic falls outside those steps.

If the travel firm is eligible and wants EFS, the builder has the firm say which requests are internal. That answer tells the builder which traffic can get EFS. To ask about EFS for the hotels, the builder contacts its Anthropic account team.